Mei is a student building a small toolkit for a capstone project. She has written the prompt she wants to reuse in Claude Code, but she does not know where to put settings like a short summary, the permitted tools or the expected inputs.

The example slash commands in the command-development skill of the plugin-dev plugin (anthropics/claude-plugins-official) place these settings in YAML frontmatter, a block at the top of the Markdown file between two `---` lines. The prompt body follows. Across the examples, four fields appear: `description`, `allowed-tools`, `model` and `argument-hint`. Each file uses only some of them. The security review example starts this way:

```markdown
---
description: Review code for security vulnerabilities
allowed-tools: Read, Grep
model: sonnet
---

Perform comprehensive security review checking for:
```

The documentation example instead pairs `description` with `argument-hint: [source-file]`.